To work with streaming TV advertisers, strategies and campaigns, Claude has a list tool and a details tool for each: `list_advertisers` with `get_advertiser_details`, `list_strategies` with `get_strategy_details`, and `list_campaigns` with `get_campaign_details`. Campaigns have two further tools, `create_or_update_campaign` and `publish_campaign`. These eight tools belong to the Vibe.co connection, offered on the Claude marketplace by the self-serve streaming TV platform Vibe.co.